**Q: Where does reg-feed-watcher get the final text of EU laws, as opposed to press coverage about them?**

From EUR-Lex. The Regulatory Source Catalog, which lists the options for the reg-feed-watcher skill in Anthropic's claude-for-legal regulatory-legal plugin, recommends EUR-Lex (`https://eur-lex.europa.eu/`) for tracking final-form EU regulations and directives. It covers publications in the Official Journal (OJ). There are two ways to reach it: a webservice and RSS by search. The webservice needs a free key; in the catalog's terms, "Key" means a free but registered API key, as distinct from a paid subscription. EUR-Lex appears among the catalog's EU and UK primary entries, and its URL was verified as of May 2026.